A recipe-planning assistant saves only the visible text of each reply to its history and throws away everything else. The developer has enabled automatic summarizing for long chats, but this habit discards the summary itself.

Threshold compaction, in beta on the Claude Messages API, summarizes older context at a token threshold and returns the result as a `compaction` block. That block must go back to the API on later requests for the conversation to continue with the shortened prompt. Appending the entire `response.content` is the simplest way. In Python, after a response arrives:

```python
messages.append({"role": "assistant", "content": response.content})
messages.append({"role": "user", "content": "Now make a shopping list"})

response = client.beta.messages.create(
    betas=["compact-2026-01-12"],
    model="claude-opus-5-6",
    max_tokens=16000,
    messages=messages,
    context_management={"edits": [{"type": "compact_20260112"}]},
)
```

The follow-up call again carries the beta header and the `compact_20260112` edit.